Two people on a platform team both need to read a bot identity's record from the Claude API. Lena wants to check one by hand from her laptop. Marcus is wiring the same lookup into an automated pipeline. Each asks where the credential is supposed to come from.

The call in question is Get Service Account, `GET /v1/organizations/service_accounts/{service_account_id}`, and it needs an OAuth access token with the `org:admin` scope. That token has two possible origins. One is a login command:

```bash
ant auth login --scope org:admin
```

The other is a workload identity federation (WIF) rule. Lena can run the command, and Marcus can look to a federation rule for his pipeline. Either origin satisfies the endpoint as long as the token has the `org:admin` scope. An Admin API key works for neither of them, since this endpoint rejects those keys.